The LaTeX output template of Anthropic's math-olympiad skill, used to typeset verified proofs, has a minimal preamble described as "Aletheia's environments, none of its ornament." It uses no `tcolorbox` and no custom colors. The class is an 11pt article with 1.25in margins, and the environments are theorem, lemma, claim, proposition, definition and an unnumbered remark.

```latex
\documentclass[11pt]{article}
\usepackage[margin=1.25in]{geometry}
\usepackage{amsmath, amssymb, amsthm, mathtools}
\usepackage[shortlabels]{enumitem}
\usepackage{hyperref}

\theoremstyle{plain}
\newtheorem{theorem}{Theorem}
\newtheorem{lemma}{Lemma}
\newtheorem{claim}{Claim}
\newtheorem{proposition}[theorem]{Proposition}

\theoremstyle{definition}
\newtheorem{definition}[theorem]{Definition}
\newtheorem*{remark}{Remark}
```